**Q: I'm fairly new to Claude Code. Claude handed part of my task to a subagent, the subagent tried to notify me, and I got `Not sent — there was no way to deliver this notification`. How do I get the notification out?**

Go back to the main conversation, the one you type into, and ask Claude to send the notification from there. The message comes from a subagent in Claude Code, and it means what it says: the subagent had no way to deliver the notification, so it wasn't sent. A request such as "Send that notification yourself, from this conversation" is enough to direct Claude to the fix.